Mei runs a small travel startup, and her chat widget prints only the first piece of each reply from Claude on Amazon Bedrock. After she gives Claude a clock function, a customer asks the time and sees "I can help you find out the current time. Let me find that information for you", and then nothing more.

The reply was not cut off. When Claude wants to use a tool, meaning a function the application runs, it returns an assistant message with multiple content parts instead of just text. The Text part is the human-readable explanation Mei's widget displayed. The `toolUse` part is structured data saying which tool to run and with what arguments, for example `get_current_datetime` with `date_format` set to `%H:%M:%S`. Mei's code has to read the whole content list, find the `toolUse` part, and act on it.